**Making a Claude sales report answer the right questions**

Suppose executives want to know whether revenue growth came from more deals or from bigger deals. For Claude to address that in a report, the question belongs in the prompt, next to a description of the audience. The user also states which period to cover, which numbers matter (such as revenue, deal count and win rate), and how to segment them. These details, together with a connected CRM system such as HubSpot, make up a sales report request in Claude.ai.